**Q: I ran `claude --teleport`, picked the stash option, and got "Nothing was stashed". Did Claude Code lose my work?**

Your work is intact. Teleporting pulls a Claude Code cloud session into your terminal, through `claude --teleport` or `/teleport` for example, and you can choose to stash local changes along the way. If a folder now sits where a git-tracked file or link used to be, Claude Code refuses the stash, because stashing that state could permanently delete the files inside the folder:

```text
Error: Nothing was stashed: "f" is now a folder in place of a tracked file or link, and stashing could delete what's in it for good. Commit the change or move the folder somewhere else, then try again.
```

Your checkout and your git index are left unchanged.